A newsroom tool sends several helper agents off to summarize council meeting transcripts. Its monitoring marks a helper as failed at the first sign of trouble, and an editor then gets an alert about a summary that may still be on its way.

Claude Managed Agents (beta) distinguishes these states on the session stream of a multiagent session, where every agent has its own thread. `session.thread_status_running` says that a thread has started activity. `session.thread_status_rescheduled` says that the thread hit a retryable error and is rescheduling. The thread has not ended, because ending is reported by a different event, `session.thread_status_terminated`. The monitoring should display "working" on the running event and "retrying" on the rescheduled one, and should not raise a failure alert for the latter. Both events include `session_thread_id` and `agent_name`, which identify the helper whose state changed.